`disableDesktopLocalSessions` turns off local Code sessions in Claude Desktop. After a device with a managed profile or registry policy moves to an Enterprise Admin Console organization, the value from the profile or its bootstrap server stops applying. The console's value applies, together with the value in Claude Code's managed settings on the device. At a launch, before the app has downloaded the console's configuration, local Code sessions stay off if the last download turned them off.